Claude Desktop's plugin copy for SSH remote sessions skips some plugins entirely. A plugin whose manifest declares hooks isn't copied to the host if its hooks stay on the device or if the device runs a version before Claude Desktop 20.3155.0. A plugin that only the device's Claude Code managed settings install and turn on isn't copied. Copying is also skipped when the session starts through a launcher on the host that locates Claude Code itself and that the host's managed settings don't name. If those settings name the launcher, hooks are copied.